A company that makes a royalty-statement explainer for record labels has a Claude organization that Anthropic limited to billing customers. Its developer holds some label records created last quarter and is about to add new ones with a basic create request containing just a name and a customer ID. For this organization that request is incomplete. Linked billing (Claude Platform OAuth, beta) charges a customer through a user profile, the record that stands for that customer. An organization limited to billing customers can't bill a profile unless the profile has this field:

```json
"access_type": "passthrough"
```

For new labels, send it in the create request along with the name and `reference_id`. For the labels from last quarter, update `access_type` on the existing profiles instead of creating new ones. The requirement applies when Anthropic has placed this limit on the organization.